**Parallel requests and spending past a monthly limit**

An app that sends many Claude API requests in parallel on a customer's behalf can end the month further above that customer's limit than an app sending one at a time. Reaching the limit doesn't interrupt work in progress, and the very request that pushes spending over the line is served too. Teams explaining the feature should not describe the amount as an exact maximum. The limit in question is the app's spend cap in Linked billing (Claude Platform beta).